To try out a Claude Code plugin that has just been built, a developer has two routes. Local testing passes the plugin's directory to the `--plugin-dir` flag:

```bash
cc --plugin-dir /path/to/plugin-name
```

Project testing instead means copying the plugin to `.claude-plugin/`. Both routes are what Claude is instructed to present during Phase 7 (Testing & Verification) of the `/plugin-dev:create-plugin` command in Anthropic's plugin-dev plugin.